**Walk me through it: how does a Claude Managed Agent get from a code change to an open GitHub PR, and which credential is used at each step?**

The workflow has three steps and two credentials. First, the agent edits files in the repository mounted as a `github_repository` session resource. Second, it pushes the branch with `git` via the `bash` tool. That push is authenticated through Anthropic's git proxy, using the resource's `authorization_token`, a GitHub Personal Access Token. Third, the agent creates the pull request by calling the GitHub MCP server's `create_pull_request` tool. This last call is authenticated via the vault, which holds the GitHub MCP OAuth credential and is attached through `vault_ids` when the session is created.